**Q: The Synthflow connector is read-only, isn't it? I assumed it could look at my workspace but never touch anything.**

No, it has write access as well. The Synthflow connector, which brings a Synthflow workspace of AI phone agents into an AI assistant, reads your workspace data and can make changes on your behalf. Its tools include ones that create, such as `create_agent`, and ones that delete, such as `delete_agent` and `delete_knowledge_base`.

Its Claude marketplace listing describes a safeguard for the riskier operations: "destructive actions like deletions are clearly marked and confirmed." That statement about marking and confirmation is made for destructive actions specifically, with deletions given as the example.